**Q: What does running a Claude Agent SDK agent on Kubernetes buy me over Docker or Modal, and what's the catch?**

Kubernetes is tier 3 in the Claude Cookbook's hosting notebook for the Python research agent, and it adds four things around the same image:

- pod-per-session isolation, so each conversation runs in its own pod
- an authenticating gateway with tenant-scoped sessions
- egress lockdown, so a prompt-injected agent reaches only `api.anthropic.com`
- a warm standby pool of pods, so new sessions avoid cold-start latency

The catch is operations: you run the cluster, the gateway and Redis yourself. It fits multi-tenant production, regulated environments, and teams that already run Kubernetes and want agents to follow the same operational model as everything else.